**How do I assert on what my mod's slash command replies?**

*I've got a Claude Code mod with a `/tally` command that reports how many tool calls it counted. In a test, how do I invoke it and check the output?*

Call `$.command.run` with the command's name and its arguments, then inspect the `text` field of what comes back. Assuming the test has already fired two tool calls with `$.tool.call`, these lines finish it:

```typescript
const answer = await $.command.run({ command: 'tally', args: '' })
expect(answer.text).toBe('Claude has made 2 tool calls since this mod loaded')
```

The name is written as `'tally'`, without the slash, and `args` is an empty string here. `expect` is imported from `'claude-code/testing'`, `$` is the first parameter of the test function, and `claude plugin test` runs the file.